A team building a recipe-scaling assistant on Claude already has a test harness, and it writes results with the team's own field names and layout. They want those results to appear in the report that the claude-api skill's build-eval workflow generates, and they need to know which fields the report expects.

The skill ships a report schema, stored in `shared/evals/report/` beside the report builders, and it is the field reference for eval results that land in a different shape. The team can compare their output with it field by field.

A custom adapter is the other route, with one condition: writing one is a feature of the full viewer, `build-report.mjs`, only. That builder is not extracted with the skill and is usually absent. If the skill directory holds only `build-report-lite.mjs`, an adapter is unavailable, which leaves matching the harness output to the schema's fields.